The CLAUDE.md of the assistant-ui × Claude Managed Agents quickstart (anthropics/claude-quickstarts) sets two naming conventions. The Anthropic SDK client is named `client`, both in code and in docs:

```
const client = new Anthropic()
```

The "CMA" acronym is never to be used. The product is written as "Managed Agents" or "Claude Managed Agents", and it is spelled out in identifiers and file names too.